**What `null` does and does not prove on a Compliance API remote session**

Several fields returned by `GET /v1/compliance/apps/sessions/remote` can be `null`, and the obvious reading is often too strong. The endpoint lists sessions such as cloud Cowork sessions and Claude Tag sessions from Slack for Claude Enterprise organizations, with coverage of some products in beta.

| Field that is `null` | Tempting conclusion | What holds |
| --- | --- | --- |
| `user` | The record is damaged | An agent owns the session, and `agent_id` (prefix `cagt_`) is set |
| `agent_id` | Data is missing | A user owns the session, and `user` is set |
| `user.email_address` | The owner is unknown | The owner is no longer a member of an organization the key can read; `user.id` identifies them |
| `started_by_user` | No human started it | On user-owned sessions it is always `null`; on agent-owned ones, no starter was recorded |
| `scheduled_task_id` | No scheduled task was involved | No task is recorded, although one may have started the session or run in it |
| `claude_project_id` | It never belonged to a project | Normally it is outside any project, but it may remain from a deleted project in the new projects experience |

Populated values have limits as well. A `scheduled_task_id`, which begins with `trig_`, names the Cowork scheduled task whose run started the session, and that task might since have ceased to exist. Nothing on the session gives the task's name or its schedule.

A populated `claude_project_id` starts with `claude_proj_` for a claude.ai project, or with `chan_` in the new projects experience, where sessions report a `product_surface` of `claude_projects`. A parser that accepts only the first prefix rejects valid project IDs.